After a teammate polished the wording of a prompt, a support engineer noticed that the next request to the Claude API was processed in full, with no reuse of earlier work. The only edit was one polite word: "Summarize this ticket history" had become "Please summarize this ticket history", at the top of a long block marked for reuse.

This is how prompt caching behaves. The marker is a cache breakpoint (`cache_control` set to `{"type": "ephemeral"}`), and a follow-up request uses the cache only if the content up to and including that breakpoint is identical to what was cached. Even a small change, such as adding the word "please", invalidates the cache and forces Claude to reprocess everything. The engineer keeps the text before the breakpoint fixed and moves any wording that varies between requests into a block after it, where content is processed normally.